**Design note: a status dashboard for the Claude Dreams API**

**Goal.** Show one row per dream. A dream is an asynchronous Claude API job that reads a memory store and past sessions, then writes a reorganized version of the store.

**Data access.** Each row is filled by `GET /v1/dreams/{dream_id}`, which exists to report a dream's status, output memory store and token usage. The dashboard repeats the call to refresh a row. Archived dreams need no separate code path, because the endpoint returns them too.

**Column mapping.** The call returns a `BetaDream` object, and we map the fields of its example response as follows.

- Identity: `id`, `type` (the value `"dream"`) and `session_id`.
- State: `status`, for example `"pending"`, plus `error.message` and `error.type`.
- Times: `created_at`, `ended_at` and `archived_at`.
- Configuration: `instructions`, `output_behavior`, `model.id` and `model.speed`.
- Memory stores: `inputs` and `outputs`.
- Tokens: the `usage` object.

**Token columns.** We display the four `usage` counters separately, under their API names: `input_tokens`, `output_tokens`, `cache_creation_input_tokens` and `cache_read_input_tokens`.

**Risk.** The Dreams API is in research preview. Its requests and responses have volatile shapes, and Anthropic may change them without the deprecation period that covers stable endpoints. To limit the impact, all parsing of `BetaDream` lives in one module that converts the response into our own row format. If a field is renamed or reshaped, that module is the only code to edit.